# Close Reading: A Messages Request That Uses an Uploaded File

The TypeScript request below asks Claude about a PDF already stored with the Files API. In it, `client` is an `Anthropic` client from `@anthropic-ai/sdk`, and `uploaded` is the object that `client.files.upload` returned earlier.

```typescript
const response = await client.messages.create({
  model: "claude-opus-5-6",
  max_tokens: 16000,
  messages: [
    {
      role: "user",
      content: [
        { type: "text", text: "Summarize the key findings in this report." },
        {
          type: "document",
          source: { type: "file", file_id: uploaded.id },
          title: "Q4 Report",
          citations: { enabled: true },
        },
      ],
    },
  ],
});

for (const block of response.content) {
  if (block.type === "text") console.log(block.text);
}
```

**The call.** This is the regular `client.messages.create` method, and no beta header accompanies it.

**The `content` array.** The user message holds two content blocks. The text block carries the question, and the `document` block identifies the file. Both PDFs and text files go in a `document` block.

**The nesting.** `source` says where the document comes from, so `type: "file"` and `file_id` belong inside it. `title` and `citations` are siblings of `source`, placed directly on the block.

**What is absent.** The request contains none of the PDF's bytes. That absence is the purpose of the Files API: one upload, followed by any number of calls that point to the file by ID. The feature is unavailable on Amazon Bedrock and Google Vertex AI, so this block shape has nothing to point to there.

**What is billed.** A short ID in the request does not make the document free. The file's content counts as input tokens when a message uses it. Uploading, listing and deleting files carry no charge.

**The loop.** `response.content` is an array of blocks, and checking `block.type === "text"` selects the ones whose `text` gets printed.